Five Zoom APIs handle tracking fields: list, get, create, update and delete. The classic OAuth scope list in the Zoom plugin for Claude, part of Anthropic's knowledge-work-plugins repository, divides them so that listing and getting belong to `tracking_fields:read:admin` while creating, updating and deleting belong to `tracking_fields:write:admin`. For the tracking fields of sub account users, one scope holds the full set of five, and it is `tracking_fields:master`.